**Q: So I was reading the quarterly tax example in the tax-season-organizer skill and saw 22% used for federal income tax. That's only an assumed number and not something settled for the user, yes?**

Yes, it is an assumption. The tax-season-organizer skill in Anthropic's Small Business plugin uses a 22% federal bracket in its worked quarterly estimate and flags it for confirmation with an accountant. The summary line reads: "Assumed bracket: 22% (confirm with accountant — household income affects this)".

Two reasons are given for the caution. Household income affects which bracket applies, and the effective rate may differ from the assumed 22%. In the example, applying 22% to adjusted net income of USD 131,968 yields a federal income tax estimate of USD 29,033, a figure that depends on that assumed bracket.